# Troubleshooting guide: where Zoom share capture exits early on Windows

The Zoom Meeting SDK share capture example for Windows, part of the partner-built Zoom plugin in Anthropic's knowledge-work-plugins repository, prints a message at most points where it gives up. The message identifies the stage that failed.

| Message | Stage |
|---|---|
| `Failed to get controllers` | `initializeShareCapture` received null from `GetMeetingShareController()` or `GetMeetingRecordingController()` |
| `Failed to start raw recording:` | `StartRawRecording()` did not return `SDKERR_SUCCESS` |
| `Failed to create renderer:` | `createRenderer(&g_shareRenderer, g_shareDelegate)` returned an error |
| `No sharing user to subscribe to` | `getSharingUserId()` returned 0 |
| `Failed to subscribe:` | The renderer's subscription returned an error |

**Controllers.** `initializeShareCapture(IMeetingService* meetingService)` needs both an `IMeetingShareController` and an `IMeetingRecordingController`. It creates the `ZoomSDKShareRendererDelegate`, which receives the frames, only when both exist. Without that delegate, `startShareCapture()` returns immediately and prints nothing.

**Order.** The last four rows match the sequence in `startShareCapture()`: raw recording, renderer, user lookup, subscription. `IMeetingRecordingController::StartRawRecording()` leads because, according to the example, raw data access requires raw recording. A failure there means none of the later steps run.

**A user ID of 0.** Three conditions produce it: a missing share controller, a null list, or a list with no entries.

```cpp
unsigned int getSharingUserId() {
    if (!g_shareController) return 0;
    IList<unsigned int>* sharingUsers = g_shareController->GetViewableSharingUserList();
    if (!sharingUsers || sharingUsers->GetCount() == 0) {
        std::cout << "No one is sharing" << std::endl;
        return 0;
    }
    unsigned int userId = sharingUsers->GetItem(0);
    return userId;
}
```

`GetViewableSharingUserList()` holds the IDs of users currently sharing, and `GetItem(index)` reads one entry. The helper always picks index 0, the first sharing user.